A forward proxy's CA (certificate authority) that was added to the images of a Claude Enterprise MCP tunnel creates extra work at upgrade time. Those self-built images have to be rebuilt on the new release, and the new digests have to be pinned. This is the second step of the upgrade, after the release is verified and before the new release is prepared.